**Q: Can Claude search my Outlook mail and find a meeting slot with two coworkers through the local Microsoft 365 connector?**

Yes. The local Microsoft 365 connector for Claude Desktop has four Outlook read tools. `outlook_email_search` searches your Outlook mail, and `outlook_calendar_search` searches calendar events. Two more tools handle scheduling: `find_meeting_availability` finds free meeting times, and `outlook_find_available_time` finds open time slots for a meeting between you and specific participants, which is the one that fits your two-coworker case. All four only read data. Putting the meeting on your calendar is a separate write action, which needs an administrator to grant the `Calendars.ReadWrite` scope.